**Troubleshooting: Slow First Token in a Long Claude API Conversation**

**Symptom.** A near-real-time agent takes too long to start responding. Its time to first token (TTFT), the wait until any response appears, is over target.

**Check that input size is the right lever.** Trimming the prompt can matter a great deal for a product judged on TTFT. The phone line in the Claude Cookbook's November 2, 2026 latency eval had a p90 TTFT of 0.70 seconds on Opus 5.5 at medium effort, so fractions of a second counted. The chat agent in that eval had a p50 of 6.1 seconds per task, mostly spent writing output. A product like that gains little from a shorter prompt.

**Cause: unused text or oversized images.** Remove the parts of the prompt the task doesn't use. Resize images to the resolution the task needs, since larger ones cost more tokens and take longer to process.

**Cause: no caching.** Without prompt caching, repeated content is reprocessed on every call. The simplest fix is automatic caching: add one top-level `cache_control` to the request, which places the cache breakpoint (the marker for how much of the prompt to cache) for you.

**Cause: stale history.** Context editing shortens a long conversation by clearing old tool results or thinking blocks the model no longer needs. On the 5.5 models, earlier thinking stays valid after an edit.

**Cause: a slow call right after a clear.** When context editing and prompt caching are both in use, every clear restarts the cache at the point of the clear. The next call reads everything after that point cold, so weigh that read against the tokens the clear removes.